An architect chats with a floor-plan assistant in read-only mode, then clicks "allow edits" so it can move walls. The developer's workaround was to start a fresh conversation with the bigger tool list, which discards everything Claude Fable 5.1 had worked out about the layout.

The Claude API lets the conversation continue. Claude Fable 5.1 has preserved thinking, meaning a `thinking` block stays valid only while the system prompt, tools and messages before it match what was sent. Two steps on the turn the permission arrives keep that match:

1. Append the editing tool to `tools` with `defer_loading: true`, never as a regular tool.
2. Announce it with a `tool_addition` block in an appended `role: "system"` message, under the beta `mid-conversation-tool-changes-2026-07-01`. The message must follow a user message, such as a `tool_result` turn.

Tools from an MCP server or plugin that connects later are handled the same way.